**Does JPMorganChase's work with Claude affect anyone besides JPMorganChase?**

Anthropic says it does. On November 9, 2026, the company stated that what JPMorganChase asks of it is shaping what it builds for other regulated institutions. Anthropic also traced how the firm's use of Claude had grown over the past year, from software engineering to cyber defense to tools for financial advisors. It summed up its aim this way: "Claude working inside the controls of one of the world's largest financial institutions is what we are building toward."